The `/demand-draft` skill in the litigation-legal plugin of Anthropic's claude-for-legal repository keeps settlement discussion off the record unless it is intended. If the intake flagged the letter as not carrying settlement-communication protection in the forum, the draft contains no offer to compromise, no "without prejudice" framing and no language that could be characterized as a settlement communication. The skill adds that protection attaches from conduct and context, and that "labeling alone is not a cure."